A logistics developer wrote a startup check for his Claude Agent SDK agent that aborts whenever an MCP (Model Context Protocol) server isn't marked `"connected"` in the `init` system message. The job keeps aborting on a server listed as `"pending"`.

The check is too strict. In the Claude Agent SDK, `"pending"` in the `init` message does not mean the server failed. It can mean the server hasn't connected yet, that its tool list was served from the cache, or that the connection deadline expired. The statuses that mark a server as unusable are `"failed"` and `"needs-auth"`.

To learn how a pending server turned out, he asks again later in the session. In the TypeScript SDK, he calls the query's `mcpServerStatus()` method. In the Python SDK, he calls `ClaudeSDKClient.get_mcp_status()`. Both return updated statuses for the servers.